**Edited the server file but forgot the sandbox files?**

Updating only `cma-server-values.yaml` leaves a Kubernetes upgrade of self-hosted Claude Managed Agents to 0.20.0 incomplete. Every sandbox values file, `cma-values.yaml` for example, must also be copied to the new archive's top directory and given the new release number, or `helm upgrade` fails. Placement matters too: the number is written at the top level of each copied file, not nested under another key. The entry to add is `release: 0.20.0`.